A release script for a karaoke-lyrics app exports a fresh auth token before calling the Anthropic CLI, `ant`. The requests still go out under an old API key that the build machine has had in its environment for months.

The CLI resolves credentials by first match, and the API key is checked before the auth token. Each has two inputs. An API key comes from `ANTHROPIC_API_KEY` or `--api-key-stdin`; an auth token comes from `ANTHROPIC_AUTH_TOKEN` or `--auth-token-stdin`. With both variables set, the key wins. Removing it for the call lets the token match:

```sh
env -u ANTHROPIC_API_KEY ant models list
```

One flag changes this picture. From `ant` 2.17.0, `--profile <name>` makes a request ignore both `ANTHROPIC_API_KEY` and `ANTHROPIC_AUTH_TOKEN`. The `ANTHROPIC_PROFILE` variable has no such effect, and `ant beta:worker` ignores the flag.